Priya maintains an online shop's front end on a Linux laptop and works with Claude Code in the terminal. She wants to know whether her browser-based checks, which launch Chromium, can run while Claude Code's sandbox stays on.

Anthropic's Claude Code changelog answers this under the headline "Chromium can now run inside Claude Code's sandbox on Linux". The change concerns the Claude Code CLI. Chromium needs to create user namespaces in order to run, and a new setting lets sandboxed commands on Linux create them. Priya enables it by setting `sandbox.allowNestedUserNamespaces` to `true` in Claude Code's `settings.json`.

The same entry carries a warning from Anthropic: with the setting on, code from a sandboxed command can end up running outside the sandbox, so she should not rely on any of the sandbox's restrictions during that time.